To choose a model for her Go tide-and-fishing forecast app, a developer opened the Claude library's code, scrolled through the predefined model names, and took the one with the highest number, assuming it must be the latest.

That assumption is unsafe. The Claude API Go SDK ships typed constants named `anthropic.ModelClaude*`, but they lag model launches. A given SDK release may have constants only for previous-generation models, so the newest-looking constant can still point to an older model. The existence of a constant is no reason to pick a model.

The better order is to decide on the model first and then write its string id, which works for every model on every SDK version. With no special requirement, the recommended default is Claude Opus 5.6:

```go
Model: "claude-opus-5-6",
```

This line goes in `anthropic.MessageNewParams`, and it compiles because `anthropic.Model` is an alias for `string`.